**The Analytics page in the Claude for Government tenant admin portal**

Analytics reports usage and estimated spend for a Claude for Government tenant. Tenant administrators can break the figures down four ways: by organization, by member, by product, or by model. The spend shown is an estimate. The page also lets them download the numbers as CSV files.